# Worked example: reading the model, skills and tools of a Managed Agents agent on Amazon Bedrock

Suppose a teammate asks how an agent is configured. The example response of Get Agent (Amazon Bedrock), a beta endpoint of the Claude API, answers that in four fields.

```json
"model": {
  "id": "us.anthropic.claude-sonnet-5-5",
  "effort": {"type": "low"},
  "inference_geo": "inference_geo",
  "speed": "standard"
},
"skills": [{"path": "/workspace/skills", "type": "sandbox_path"}],
"mcp_servers": [
  {
    "gateway_arn": "arn:aws:bedrock-agentcore:us-east-1:111122223333:gateway/example-gateway-a1b2c3d4e5",
    "name": "example-mcp",
    "type": "aws_agentcore_gateway"
  }
],
"tools": [
  {
    "configs": [],
    "default_config": {"enabled": true, "permission_policy": {"type": "always_ask"}},
    "type": "agent_toolset_20260401"
  },
  {
    "configs": [],
    "default_config": {"enabled": true, "permission_policy": {"type": "always_ask"}},
    "mcp_server_name": "example-mcp",
    "type": "mcp_toolset"
  }
]
```

Start with `model`. It is an object rather than a plain string, so the model identifier, `us.anthropic.claude-sonnet-5-5`, sits under `id`. Beside it are `effort`, itself an object with the type `low`, then `inference_geo`, and `speed` with the value `standard`.

Next comes `skills`, an array with one entry. That entry has the type `sandbox_path` and gives the `path` `/workspace/skills`.

The `mcp_servers` array lists the agent's MCP (Model Context Protocol) servers. Its single entry is of type `aws_agentcore_gateway`, carries the name `example-mcp`, and points to a gateway through the Amazon Resource Name in `gateway_arn`.

Finally, `tools` holds two toolsets, one of type `agent_toolset_20260401` and one of type `mcp_toolset`. Only the second has an `mcp_server_name`, and its value, `example-mcp`, is the same name found in `mcp_servers`. Both toolsets have an empty `configs` array and a `default_config` with `enabled: true` and the permission policy type `always_ask`.